**Error handling for a `fetch` call in a TypeScript tool**

*Experienced TS dev, first Agent SDK project. What's the pattern for surfacing HTTP failures from a `tool()` handler that uses `fetch`?*

In the Claude Agent SDK for TypeScript, test `response.ok` and return the status as an error result, then let a surrounding `try/catch` deal with network errors and invalid JSON. The handler looks like this:

```typescript
async (args) => {
  try {
    const response = await fetch(args.endpoint);
    if (!response.ok) {
      return {
        content: [{ type: "text", text: `API error: ${response.status} ${response.statusText}` }],
        isError: true
      };
    }
    const data = await response.json();
    return { content: [{ type: "text", text: JSON.stringify(data, null, 2) }] };
  } catch (error) {
    return {
      content: [{
        type: "text",
        text: `Failed to fetch data: ${error instanceof Error ? error.message : String(error)}`
      }],
      isError: true
    };
  }
}
```

Setting `isError: true` on each failure branch marks the call as failed, and Claude reads your description of the problem.